Sora 2 is one of the hosted video models that the QuickDesign CLI skill lets Claude use through the `quickdesign` command, and its reference card is `models/sora2-i2v.md`. The skill assigns it to cinematic single-shot clips in which audio quality drives the choice, at lengths of 4, 8 or 12 seconds. Sora 2 is not a default: Claude uses it only when the user explicitly opts in, for example by saying "use Sora 2".